A ticket resale marketplace runs a PHP storefront and a Go backend, and both need to attach sales exports to agent sessions. An engineer copies a field name from a colleague's Python script and cannot find it in either SDK.

The field exists in both. Claude Managed Agents (beta) spells the parameter that sets a file's sandbox location according to the SDK language:

| Language | Spelling |
|---|---|
| Default, including Python | `mount_path` |
| Java, PHP | `mountPath` |
| C#, Go | `MountPath` |

The colleague's Python entry was:

```python
{"type": "file", "file_id": "file_abc123", "mount_path": "/sales.csv"}
```

So the PHP storefront uses `mountPath` and the Go backend uses `MountPath`. Neighboring names shift too: `file_id` is `fileID` in PHP and `FileID` in Go, and the `resources` array is `Resources` in Go. Under any spelling, the value `/sales.csv` places the file at `/mnt/session/uploads/sales.csv`.